A Bundle can be attached to a Slack channel or to a Slack workspace, and a Terraform configuration may need to tell the two kinds of attachment apart. The Anthropic Terraform provider (public beta) marks each result of the `anthropic_beta_claude_tag_bundle_targets` data source with one of exactly two strings, "slack_channel" or "slack_workspace". The read-only attribute that carries this string on every entry of `items` is `type`.

```hcl
data "anthropic_beta_claude_tag_bundle_targets" "kinds" {
  bundle_id = "capp_..."
}

output "channel_targets" {
  value = [for t in data.anthropic_beta_claude_tag_bundle_targets.kinds.items : t if t.type == "slack_channel"]
}
```